**What's the safest way to blank out a Claude Tag Bundle's instructions from our Go service? Does omitting the field do it?**

Omitting it changes nothing. Send an empty string to Update Bundle instead. The field is `instructions` in the JSON body and `Instructions` in Go and C#:

```json
{"instructions": ""}
```

A `null` value also clears the instructions, but some clients drop `null` fields from the request, which turns your clear into an update that leaves the instructions alone. The empty string avoids that.

When you send text, it replaces the stored instructions and isn't trimmed, so leading and trailing white space stays in place. The Claude Tag API is in beta and is limited to Claude Enterprise organizations.